**There's eval budget left over and a teammate wants to run a few more Claude model/effort combos for peace of mind. Any harm?**

Skip them. Once the model×effort walk of a Claude cost-reduction search has stopped, probing more cells (model and effort pairings) "to be sure" is a mistake. The walk ended because no unprobed cell projected under the incumbent's cost and the extension trigger was quiet, so the incumbent, your current best configuration, is already the answer.

If the team wants information from beyond the walk, there is a sanctioned way to buy it: the declared quality-reference cell, a pairing designated as the quality reference. Spend on that cell rather than on ad hoc probes.